**My company has Claude Team. A friend with a personal account has an "Export data" button under Privacy, and I don't. Why?**

On Team and Enterprise plans, member exports depend on an organization setting called "Allow members to export their own data". An organization Owner or Primary Owner has to turn it on, so ask an owner whether it's enabled.

Once the setting is on, the steps match your friend's: open Settings > Privacy on the Claude web app or Claude Desktop, click "Export data", and wait for the emailed link to your own chats. Primary Owners are a separate case. They don't get this button in their personal settings, because they export the whole organization's data instead.